Public addresses are the only ones that a self-hosted Claude Managed Agents server will connect to for a Git hostname, unless that hostname has been marked as resolving to a private address. An internal Git host therefore gets listed twice. It goes first in `git.allowed_hostnames`, which permits sessions to use repositories on it, and then, without any port, in `git.private_hostnames`. The second setting is file-only, meaning that no environment variable corresponds to it.